**Q: How do filters work on computed columns in Notion, the rollups and formulas?**

Both work by nesting another condition. In the Notion API reference from the notion-api skill of Anthropic's claude-tag-plugins repository, a `rollup` property has the value shape `{rollup: {type, number|date|array, function}}`. It is filtered with `number`, `date`, `any`, `every` or `none`, and inside that you nest the condition of the target type.

A `formula` property has the value shape `{formula: {type, string|number|boolean|date}}`. It is filtered with `string`, `number`, `checkbox` or `date`, with the matching condition nested inside. The value side uses the name `boolean` where the filter side uses `checkbox`. The same reference lists the `verification` property as read-only.